A support engineer at a travel agency is designing the log format for failed credential calls to the Claude API beta. She wants each log line to name the credential involved whenever the error supplies one, and she needs to know which errors do.

Two error details objects in the Claude API's Beta reference include a `credential_id` string in addition to `error_code`:

- `BetaCredentialAlreadyExistsErrorDetails`, with `error_code: "credential_already_exists"`
- `BetaCredentialHostInUseErrorDetails`, with `error_code: "credential_host_in_use"`

In both objects, `credential_id` is a credential identifier that starts with `apc_`. The other credential error details objects, such as `BetaCredentialReadOnlyErrorDetails`, list only `error_code`. She makes her logger read `credential_id` when the code is one of those two strings and leaves that column empty otherwise. The `apc_` prefix lets her colleagues spot the identifiers when they search the logs.